**In Claude Code, how do I jump to the beginning or end of what I'm typing without holding down an arrow key?**

Press `Ctrl+A` to put the cursor at the start of the current line, and `Ctrl+E` to put it at the end. Both shortcuts work in the interactive prompt of a Claude Code session.

When your prompt has several lines, the two keys act on the current logical line, which is the line the cursor is on. In a three-line prompt with the cursor in the middle of line two, `Ctrl+A` lands at the start of line two and `Ctrl+E` lands at its end. Neither key goes to the top or bottom of the whole prompt.